An agent able to create test files also holds tools that could change application code in the shared container. A test-writing subagent in Claude Managed Agents (beta) needs write and run tools to do its job, so removing them is not the way to fence it in. The boundary is stated in words: leave non-test code untouched, report suspicious code under test without changing it, and return pass/fail, relevant output and the paths of the files added. Those instructions belong in the test writer's `system` prompt.